Five minutes is the lifetime of every automatic cache breakpoint that the Claude API adds to server tool results like web fetch or code execution output. It is the default TTL, and a developer's choice of a 1-hour TTL on their own `cache_control` markers leaves it unchanged. A request that uses only 1-hour markers and calls a server tool may therefore report 5-minute writes, listed in the response `usage` under `cache_creation.ephemeral_5m_input_tokens`.